A developer who already holds specific Workspace IDs can fetch just those Workspaces, up to 100 per request, from the Claude API's beta List Workspaces endpoint (`GET /v1/organizations/workspaces`). Fewer results than requested IDs may come back. Any Workspace the caller can't list is omitted, archived ones still depend on `include_archived=true`, and the organization's default Workspace still depends on `include_default=true`. The filter that selects by ID is the query parameter `ids[]`.